`null` is how Claude Enterprise Analytics API cost and usage reports mark an unattributed row. In a report grouped by `model`, usage or cost with no attributed model, such as code execution and some flat fees, has `model: null` and can also have `context_window: null`. In a report grouped by `product`, usage or cost with no known product has `product: null`. Before November 1, 2026 (UTC), some rows without a model have `model: "no-model"` instead, and both values should be treated the same.

```python
no_model = row["model"] in (None, "no-model")  # Python
```